**I restored a saved request in Go, bumped `MaxTokens`, and sent it. The old limit still went out. What did I miss?**

If you restored it with `param.SetJSON`, that is expected. In the Anthropic Go SDK (v1.20.0 or later), this function attaches raw JSON to a parameter struct. For `MessageNewParams`, the SDK then sends that JSON in place of the struct's body fields, even when you edit one of them.

```go
param.SetJSON(b, &params) // b is the stored JSON, params is a MessageNewParams
params.MaxTokens = 2048   // not sent: the request body is still b
```

Fields filled by `UnmarshalJSON` are there for reading. For a different body, attach JSON that already contains the value you want.